A support-ticket agent has caught a tool call whose streamed arguments will not parse. The developer knows that Claude should be told, but is unsure what the reply message should look like.

With fine-grained tool streaming on the Claude Messages API (`eager_input_streaming` set to `true`, so input arrives unvalidated), the reply is a `tool_result` content block flagged as an error. He wraps the bad text in an object with the single key `INVALID_JSON`, serializes that object to a string, places the string in `content`, and sets `is_error` to `true`:

```json
{
  "type": "tool_result",
  "tool_use_id": "toolu_01A09q90qw90lq917835lq9",
  "is_error": true,
  "content": "{\"INVALID_JSON\": \"<the unparseable input you received>\"}"
}
```

Here `content` is a string, which is why the inner quotes are escaped. The `tool_use_id` shown is an example value. This pattern excludes a strict tool call whose block stays open.